"Confirm Cleanup + Upgrade Posture" is step 5 of the Video SDK React Native runbook in the partner-built Zoom plugin (anthropics/knowledge-work-plugins). For cleanup, it tells a Zoom Video SDK React Native app to leave or end the session and release helper/client resources, and to remove listeners so that a rejoin does not produce duplicate callbacks. For upgrades, it says to re-check SDK version compatibility before deployment updates.